A solutions consultant is writing an inventory for a client bank, which wants to know exactly how many capabilities come in a package for dealmakers and how they are organized.

The package is the Investment Banking Plugin from Anthropic's `anthropics/financial-services` repository. It includes nine skills in three categories:

| Category | Skills |
|---|---|
| Deal Materials | cim-builder, teaser, process-letter, buyer-list, datapack-builder |
| Presentations | strip-profile, pitch-deck |
| Transaction Support | merger-model, deal-tracker |

Deal Materials is the largest group with five skills, and the other two categories have two each. The consultant keeps this count separate from the plugin's slash commands, of which there are seven. Some names appear in both lists, such as teaser and `/teaser`, while datapack-builder and pitch-deck have no command of the same name. CIM, as in cim-builder, stands for Confidential Information Memorandum.